External key endpoints, at `/v1/organizations/external_keys`, are the Admin API's interface for customer-managed encryption keys (CMEK) on two cloud platforms. Claude Platform on AWS offers register, get, list, update and delete, and a key is validated when it is attached to a workspace. Claude Models on Google Cloud (Anthropic managed) offers create, get, list, update and delete, while verifying and attaching a key follows the Google Cloud KMS setup for CMEK.